**An error result despite accepting an MCP elicitation**

A waiting MCP tool call in Claude Managed Agents on Amazon Bedrock (beta) can end in an error result even though the application accepted the elicitation, meaning the MCP server's request for a person to sign in or consent. Three changes cause this: the tool was removed, the tool was disabled, or the `mcp_servers` entry with that server's name was changed before the answer. Under any of them the service skips the repeat call that an `accept` response would otherwise start.